**Tightening outbound network rules on Kubernetes**

A game studio runs an MCP tunnel for Claude Enterprise on Kubernetes so that producers can query the build tracker from Claude. An engineer wants to narrow which destinations the tunnel's pods can reach. She assumes that a mistake would show up as new pods failing to start while the old ones carry on.

That assumption fails for this kind of edit. A change to the tunnel's egress policy, which holds the rules for outbound connections, takes effect on the running pods immediately. The same is true of any other `networkPolicy` value. A wrong egress rule cuts the running pods' connections before any rollout check happens, so this command comes too late to protect them:

```bash
kubectl -n mcp-tunnel rollout status deployment/mcp-tunnel
```

She should check the edited rules before deploying them.